**`-p` with Claude Code channels**

The `-p` flag runs Claude Code in non-interactive mode. When channels, the research preview MCP servers that push events into a running session, are used in that mode, Claude Code disables the tools that need terminal input. Multiple-choice questions and plan mode approval are examples. Turning them off means the session never stalls while waiting for someone to respond at the terminal.